**Claude Tag bundle for clone credentials behind an Agent Proxy**

A Claude Tag bundle is where you save the git credential for a Claude Code self-hosted runner's HTTPS clone when the runner is behind a self-hosted Agent Proxy. In that setup the clone travels through the Agent Proxy without the machine's own git sign-in. Two exceptions exist: a runner that uses Anthropic-managed git (`--use-anthropic-git-proxy`) and a runner that uses a `checkout` lifecycle hook. Self-hosted environments are in public beta on Team and Enterprise plans.